`C2` and `C1` are two values of `geometry_path`, the claude-for-manufacturing intake form field that says how a part's shape reaches the estimate. `C2` is the normal case: a drawing exists as a PDF, an image or a text extract, and the part is built from that drawing at the design step. `C1` applies when there is a STEP or other 3D file and no drawing. The file is imported and read, and nothing is generated. STEP import is unverified.